**Q: How can I measure whether giving an AI model extra context improves output, instead of going by feel?**

Use the before-and-after exercise from Claude Academy's AI Capabilities and Limitations course. Pick a task that benefits from context only you hold, then follow these steps:

1. Write two or three lines defining what "good" looks like for the output, clearly enough that a stranger could evaluate it.
2. Run the bare request with zero context and save the output.
3. Start a fresh conversation and run the same task, supplying your style guide, past example, or constraints upfront.
4. Compare both outputs against your definition of "good."

The gap between the two outputs is your measure of what the context added for that task.